An engineer on a heavy project may need a higher cap than the rest of a Claude Enterprise organization, and later need to go back to normal. The exception is called a per-user override. Create it through the Spend Limits API with the first call below and undo it with the second, using an Enterprise Admin API key that has `write:spend_limits`:

```text
POST /v1/organizations/spend_limits
DELETE /v1/organizations/spend_limits/{spend_limit_id}
```

Check before undoing it: the engineer drops back to an inherited limit only if one is configured, and otherwise has no limit at all.